A product designer notices that Claude, answering in the design team's Slack channel, seems to know a naming convention that was only discussed in a public engineering channel. She starts to wonder whether plans from her invite-only launch channel could surface elsewhere in the same way.

The behavior comes from how Claude Tag, the Claude app that works in Slack channels, keeps memory. It holds separate notes for each channel. From a public channel it can also save workspace notes, and those inform its replies in every channel in the workspace, which is how a convention from engineering can show up in design.

Private channels work differently. Notes from a private channel stay in that channel's own store and aren't read anywhere else, so what Claude notes in her launch channel does not inform replies in other channels.